**If I mark the end of each command with an echoed string, won't that string show up in the output I send back to Claude's bash tool?**

Not in Anthropic's Python example, because the read loop breaks before storing that line. The marker, called a sentinel, exists because a pipe to a live bash process never reports end-of-file, so the reader needs another way to know the command's output is complete.

```python
def execute_command(self, command):
    sentinel = f"__CLAUDE_BASH_DONE_{uuid.uuid4().hex}__"
    self.process.stdin.write(f"{command}\necho {sentinel}\n")
    self.process.stdin.flush()

    output = []
    for line in self.process.stdout:
        if sentinel in line:
            break
        output.append(line)
    return "".join(output)
```

Every call generates a fresh sentinel, writes the command followed by the `echo` to stdin, and flushes. It then collects stdout one line at a time and stops at the first line containing the sentinel, which stays out of the returned string.